**How do I write the Python function behind a Claude Managed Agents custom tool so the async tool runner picks it up? Can I name it anything?**

Name it exactly as the custom tool is named on the agent. Define it as an async function and decorate it with `@beta_async_tool`, imported from `anthropic`. For an agent with a custom tool called `run_tests` whose input is a `test_path` string:

```python
from anthropic import AsyncAnthropic, beta_async_tool

@beta_async_tool
async def run_tests(test_path: str) -> str:  # named as on the agent
    return "All 42 tests passed."
```

Pass the function to the session tool runner, the beta SDK helper that runs allowed custom tool calls and sends their results: `client.beta.sessions.events.tool_runner(session.id, tools=[run_tests], max_idle=None)`, where `client` is an `AsyncAnthropic()` instance.